**Q: How does the Java Spring AI chatbot know how to launch the Brave Search MCP server?**

It reads `mcp-servers-config.json`, the file that `spring.ai.mcp.client.stdio.servers-configuration` points to. Model Context Protocol (MCP) servers that use the stdio transport are defined there under the `mcpServers` key:

```json
{
  "mcpServers": {
    "brave-search": {
      "command": "npx",
      "args": ["-y", "@modelcontextprotocol/server-brave-search@0.6.2"],
      "env": {
        "BRAVE_API_KEY": "<PUT YOUR BRAVE API KEY>"
      }
    }
  }
}
```

The entry is named `brave-search`. Its `command` is `npx`, which comes with npm, and its `args` select version 0.6.2 of the `@modelcontextprotocol/server-brave-search` package. The `env` object holds `BRAVE_API_KEY`. Replace the placeholder with your Brave Search API key and keep that key secure.